**Questions about the Claude Managed Agents example data**

The directory `managed_agents/example_data/` in Anthropic's claude-cookbooks repository holds the fixtures, or sample inputs, for notebooks about Claude Managed Agents, Anthropic's hosted runtime for stateful, tool-using agents.

*Does anything in the directory reach the network?*

With one exception, everything in it runs offline. The mock command-line tools read and write local JSON where a real tool would make a network call, and the test runners are `python3 -c` invocations.

*What is the exception?*

It is the review step for `agent_log_review/`, which is Part 3 of `CMA_agent_security_review.ipynb` and the only part of that notebook that calls a model. Parts 1 and 2 complete offline in seconds.

*How long does that step take, and what does it cost?*

Part 3 needs about ten minutes. Reading the twenty example sessions costs an estimated $0.09 at list prices on the default model, Claude Haiku 5.5. On Claude Opus 5.5 the estimate is $2.79.

*Why are the fixtures so small?*

The size is deliberate. A person should be able to read one in a couple of minutes, opening the files and following the agent's reasoning, while the data still leaves something genuine to work out.

*How does a small dataset still leave something to work out?*

The transactions for `CMA_with_mongodb_atlas.ipynb`, which grounds a fraud-review agent in MongoDB Atlas retrieval, show one approach. They span five lanes (clean approve, clear reject, structuring, high value and fraud ring), which gives both hybrid retrieval and the graph traversal something genuine to surface. The set also contains borderline cases that the agent should escalate rather than auto-decide.